**Getting `status.type` back to `active` with a single sign-on token**

To bring a paused agent on a self-hosted Claude Managed Agents server back to `active`, send one request to your own server. Aiming it at `https://api.anthropic.com` would deliver your credential to Anthropic, so build the URL from `$ANTHROPIC_BASE_URL`. This version authenticates with a single sign-on token:

```bash
curl "$ANTHROPIC_BASE_URL/v1/agents/agent_local_011CYm1BLqPXpQRk5khsSXrs/unpause" \
  -sS \
  --fail-with-body \
  -X POST \
  -H "Authorization: Bearer $ANTHROPIC_AUTH_TOKEN" \
  -H "anthropic-version: 2026-10-21" \
  -H "anthropic-beta: managed-agents-2026-04-01"
```

Without a token, put the server API key in an `x-api-key` header instead. The call is `POST /v1/agents/{agent_id}/unpause`, and its response body is the agent.